A configuration file on a build engineer's laptop changed overnight, and nobody at the robotics company knows how. The engineer had been using Claude Code while signed in with a Claude Enterprise account, so a colleague pulls the session record and expects a complete history of the machine.

The record comes from the local session endpoints of the Compliance API, which return sessions that users run on their own machines. A Compliance Access Key with `read:compliance_user_data` retrieves them. These sessions are captured only as their requests reach the Claude API. On-device activity that never reaches the API is not captured.

The transcript therefore shows what Claude was asked to do and what it returned: user prompts, assistant text, and tool calls and results. It is no log of what occurred on the device. If the engineer edited the file by hand and that edit never entered a request, the transcript holds no trace of it.